**Q: How do I archive a memory store for Claude Managed Agents on Amazon Bedrock? And can I bring it back later if I change my mind?**

Send a POST request to the beta endpoint below, putting the store's ID in the path:

```
POST /anthropic/v1/memory_stores/{memory_store_id}/archive
```

A memory store is a named container for agent memories, and this call archives the one whose ID you give. As for bringing it back: you can't. Archiving a memory store on Amazon Bedrock can't be undone, so check the ID before you send the request. The example request for this endpoint includes the header `anthropic-beta: managed-agents-2026-04-01`, and a successful call answers with status 200 and the memory store object.